**Comparison: how finely Zoom products split their scopes**

Zoom products divide their granular OAuth scopes, the strings listed for each API endpoint, to different degrees. The table compares four resources using the granular scopes reference in the partner-built Zoom plugin for Claude (anthropics/knowledge-work-plugins). The channel row reflects the Chat Channels table.

| Resource | Create or add | Get | List | Update | Delete or remove |
|---|---|---|---|---|---|
| Task | `tasks:write:task` | `tasks:read:task` | `tasks:read:list_tasks` | `tasks:update:task` | `tasks:delete:task` |
| Task assignees | `tasks:write:assignees` | `tasks:read:assignees` | | | `tasks:delete:assignees` |
| Team Chat channel | `team_chat:write:user_channel` | `team_chat:read:channel` | `team_chat:read:list_user_channels` (a user's channels) | `team_chat:update:channel` | `team_chat:delete:channel` |
| SCIM group or user | `scim2:admin` | `scim2:admin` | `scim2:admin` | `scim2:admin` | `scim2:admin` |

Tasks and Team Chat channels get a separate scope for each action. Every scope in the first three rows has an `:admin` variant, apart from `tasks:write:task`, which stands alone for creating a task. Channel creation is also the one action in its row that uses the resource name `user_channel`.

SCIM sits at the opposite end. The single scope `scim2:admin` serves all listed Group and User endpoints, including deactivating a user.

The QSS Dashboards endpoints split by event type and are both read scopes. The meeting participants QoS Summary list uses `dashboard:read:list_meeting_participants_qos:admin` or `dashboard:read:list_meeting_participants_qos:master`, while the webinar version uses `dashboard:read:list_webinar_participants_qos:admin` or `dashboard:read:list_webinar_participants_qos:master`.